**Decision Guide: How Much Access Should Claude Have in Spark?**

The Spark plugin from the Claude marketplace connects Claude to email and calendars in Spark. Permissions are not set once for everything. Every account and every shared inbox carries its own access level, chosen from read-only, triage or send, and the setting lives in Spark Desktop > Settings > AI Agents.

The plugin's listing describes two kinds of permission beyond reading. Write access covers drafting, triage and contact management. Send access covers sending drafts and managing calendar events. Neither is available until the user enables it for that account or shared inbox. These questions help in making the choice.

**Should Claude write messages?** The plugin can create new emails, replies and forwards, with attachments or from saved templates, and it can share drafts with teammates for review. Drafting depends on write access.

**Should Claude send those messages?** A message can go out immediately or be scheduled for later. Sending drafts is a separate permission and works only where send access is on.

**Should Claude consult the calendar or change it?** Looking up events and finding mutual availability with teammates are listed features. The send access requirement is attached to changes: creating, updating or deleting events, RSVPing to them, and inviting or removing attendees.

**Do the answers differ between mailboxes?** If they do, the levels can differ too. A user might set a personal account to send and leave a shared inbox at read-only.